Priya manages a bakery and has just sold an old tablet, and she isn't sure that she signed out of Claude on it first. She wants exact steps to end every login on her account.

Claude lets her log out of all active sessions from the web version; the iOS and Android apps don't currently have the option. The procedure is:

1. Visit claude.ai in a web browser.
2. Sign in to the account.
3. Click the initials in the lower left corner.
4. Select "Settings" from the menu.
5. Go to the "Account" section.
6. Click the "Log Out" button.
7. Confirm the choice when prompted.

Once Priya confirms, she is signed out immediately on every device where she was logged in, the tablet included.